Before handing a wine-pairing app over to a new team, its developer must report which keys in the app's workspace are still switched on. Screenshots of the Claude Console were the first attempt, and they went stale within a day.

The Admin API on Claude Platform, which manages keys programmatically, can produce the report on demand. In the Python SDK, two filters narrow the key list: `status="active"` and the workspace's `wrkspc_...` ID.

```python
import anthropic

client = anthropic.Anthropic()

api_keys = client.organization.api_keys.list(
    limit=10, status="active", workspace_id="wrkspc_01JwQvzr7rXLA5AGx3HKfFUJ"
)

for api_key in api_keys:
    print(api_key.id, api_key.name, api_key.status)
```

Every result has an `id`, a `name` and a `status`. The loop pulls more pages on its own, so `limit=10` is the page size. One gap belongs in the handover notes: keys scoped to the organization can work in several workspaces, and the `workspace_id` filter leaves them out.